**Q: I remember the 90% number in Anthropic's Artemis case study being about detection coverage, not response speed. Do I have that right?**

Yes. According to Anthropic's case study, Artemis, a cybersecurity startup whose platform runs on Claude, delivered a 90% increase in detection coverage. The case study ties that gain to environment-specific detections, meaning detections made for a particular customer's environment rather than generic rules, which are automatically built and tuned from day one. Response speed has its own, separate figure in the same case study: a 96% reduction in mean time to resolution.